**Q: Our ingress already terminates TLS. I assumed the Claude apps gateway still needs its own certificate in the config. Is that right?**

No. The `tls` block is optional, and you omit it when the Claude apps gateway runs behind a TLS-terminating ingress. It belongs to the `listen` section of `gateway.yaml`, which also takes `host` (the bind address), `port`, `public_url` and `trusted_proxies`, where you list your proxy's source ranges.

```yaml
listen:
  host: 0.0.0.0
  port: 8080
  public_url: https://claude-gateway.internal.example.com
  # tls:
  #   cert: /certs/gateway.crt
  #   key: /certs/gateway.key
  # trusted_proxies:
  #   - <your-proxy-source-ranges>
```

Uncomment `tls` and give it the `cert` and `key` paths if the gateway should terminate TLS itself. A relay that isn't listed in `trusted_proxies` makes the gateway see the relay's address in place of the client's.